The Timeline / Gantt view is one of the roadmap formats described in the roadmap-update skill of the Product Management plugin, in the GitHub repository anthropics/knowledge-work-plugins. It is calendar-based and places items on a timeline, showing start dates, end dates and durations, visualizing parallelism and sequencing, and showing dependencies between items. The skill recommends it for execution planning with engineering and for identifying resource and scheduling conflicts. It warns that the format is not good for communicating externally, because it creates false precision expectations.